After a leak, a greenhouse equipment maker permanently shut down the early private link that let Claude read its sensor data. The engineer plans to build a replacement the same afternoon, but one prerequisite is missing.

The company's research preview MCP tunnel in claude.ai showed no banner on its page, only a **Tunnel token**. That display means the organization doesn't have access to MCP tunnels. Because the token's value could be shown, the Owner followed the "This is a beta tunnel" steps and archived the tunnel. The last of those steps is contacting the Anthropic account team, and when the page had no banner, that message should also request access to MCP tunnels. Setting up a new tunnel requires this access.